Attempts under `fallbacks` are independent of one another. Server-side fallback, a Claude API beta that retries classifier-refused requests, builds every attempt from two inputs: the original request and that attempt's own entry. The fields `messages`, `system`, `tools`, `tool_choice` and the others carry over unchanged, and each attempt uses the request's `service_tier`. An attempt's `max_tokens` limits its own output only, so the total output of a stream can be higher than that value.